**Q: Say I reach sign-off in the aia-generation skill and admit that no attorney has looked at the assessment. What happens then, especially if I don't have a lawyer to call?**

For a non-lawyer in that position, the aia-generation skill (ai-governance-legal plugin, anthropics/claude-for-legal) tells Claude to generate a one-page brief to bring to an attorney. The brief covers the system, the regulatory classification, the risks identified, the mitigations in place, residual risk, open questions, and what to ask the attorney before certifying the AI impact assessment.

For finding a lawyer, the skill calls your professional regulator's referral service the fastest starting point. It names the state bar in the US, the SRA/Bar Standards Board in England & Wales, and the Law Society in Scotland, NI, Ireland, Canada and Australia, or your jurisdiction's equivalent.